Any MCP server that belongs to the right category will work with the Enterprise Search plugin in anthropics/knowledge-work-plugins, even though the `.mcp.json` file comes with particular servers pre-configured. The reason is that workflows refer to kinds of tools (chat, email, cloud storage and so on) instead of naming individual products. The plugin's CONNECTORS.md file has a term for this property: it calls plugins "tool-agnostic".